**How do I read the Foundry resource name in Anthropic Java SDK v3?**

*I log `backend.getResource()` at startup, and the method no longer exists.*

Call `resource()` on `FoundryBackend`. In v3 the method lost its `get` prefix and returns an `Optional`:

```java
// v2
String resource = backend.getResource();

// v3
Optional<String> resource = backend.resource();
```

Five getters on `RequestOptions` went through the same double change. `getResponseValidation()`, `getTimeout()`, `getFollowRedirects()`, `getFallbackState()`, and `getOpenTelemetry()` are now `responseValidation()`, `timeout()`, `followRedirects()`, `fallbackState()`, and `openTelemetry()`. All six returned the bare value in v2, with `null` meaning there was none, so update the variable types and the null checks along with the method names.